Cerebrium Skills, a plugin in the Claude marketplace, comes with guidance on three subjects, according to its listing: the `cerebrium.toml` file, hardware and autoscaling. The listing calls this guidance verified, using the phrase "with verified cerebrium.toml, hardware and autoscaling guidance". The description attaches that guidance to the plugin's stated purpose of deploying and operating real-time AI workloads on serverless GPU and CPU.